**Q: I want a report row with title, uploader, date and project for a project document that's since been deleted. Can the upload event fill all four columns?**

It fills three. After a text project document (`claude_proj_doc_...`) is deleted, the Claude Compliance API's document content and metadata endpoints return 404, and the `claude_project_document_uploaded` activity record becomes the way to recover metadata. That record shows who uploaded the document, when the upload happened, and which project received it.

The document's name is not part of the record, so the title column can't be populated from it. To verify the deletion first, call `GET /v1/compliance/apps/projects/{project_id}/attachments` and check that the document is missing from the project's current attachments.